After connecting her firm's systems to Claude, an office assistant at a trading company faces an empty chat box and is unsure what to type first.

The listing for AnythingMCP, the Claude marketplace plugin that turns business APIs into tools Claude can use, suggests five questions to try:

- "What is the 10-year Bund yield today?"
- "Is DE811569869 a valid EU VAT number?"
- "Show my open weclapp quotations older than two weeks."
- "Which Etsy listings sold last week?"
- "Any active civil-protection warnings in Germany right now?"

All five are ordinary sentences with no code in them. Two concern a business's own records in weclapp and Etsy, and three ask about public information. If her company uses weclapp, one of AnythingMCP's ready-made connectors, she can start with the question about quotations older than two weeks.